One lab at a biopharma company has had a good result with AI, but no other department has followed. Marguerite, who heads learning and development, is asked how to spread the practice and train staff in ways that last.

The third part of Anthropic's The Enterprise AI Transformation Guide for Life Sciences, titled "Scale impact," addresses the move from isolated wins to AI across discovery, clinical and regulatory work. It covers three things. One is how to structure centers of excellence with cross-functional representation. Another, closest to Marguerite's job, is how to build upskilling programs that stick, such as hackathons, mentorship or rotations. The last is how to govern AI that can scale.